An AppFolio user who wants to operate a portfolio from within Claude has a connector for that purpose in the Claude marketplace. Its listing invites users to "Use Claude to get real work done in AppFolio" and offers an "Add to Claude" button. The connector's name is AppFolio Realm-X.